**Q: Noisy daily metric. What smoothing does the statistical-analysis skill in Anthropic's Data Analyst plugin use?**

It uses moving averages, and it shows two window lengths in Python:

```python
# 7-day moving average (good for daily data with weekly seasonality)
df['ma_7d'] = df['metric'].rolling(window=7, min_periods=1).mean()

# 28-day moving average (smooths weekly AND monthly patterns)
df['ma_28d'] = df['metric'].rolling(window=28, min_periods=1).mean()
```

According to the statistical-analysis skill, the 7-day window suits daily data that has weekly seasonality, meaning a pattern that repeats each week. The 28-day window smooths both weekly and monthly patterns. Both lines pass `min_periods=1` and differ only in the `window` value and the name of the output column. The skill presents moving averages as one of its tools for identifying trends.